**`mcp__memory` and `mcp__memory__*`**

`mcp__memory` and `mcp__memory__*` are the only two `disabledBuiltinTools` entries that turn memory off in Claude Desktop on third-party (3P). A broader pattern, `mcp__*` for example, leaves memory on. Both entries have a second effect: each blocks an MCP server named `memory`. An organization that listed either entry earlier just to block such a server will see Claude's memory turn off when a device updates, since the entry controls memory in Claude Desktop 19.9903.0 or later.